**Questions and answers: is AI Fluency for Scientists (beta) a fit?**

*I'm a clinical researcher who has never used an AI tool. Can I take it?*
Yes. This Claude Academy course is aimed at working life scientists in bench, computational or clinical roles, and no AI experience is needed.

*How much time does it take?*
The course runs 3 hours across 40 lessons. A single lesson takes between 2 and 7 minutes, and most of them have you doing an exercise in Claude.

*Will I get a badge?*
No. AI Fluency for Scientists (beta) offers no completion badge.

*How does it help me trust what Claude gives me?*
Two of its learning goals address this. You learn to request answers you can check, with the code, assumptions and sources shown, and you learn to hand off a whole workflow and then test whether you can trust the result.

*Does it cover sensitive data?*
It teaches how to get help analyzing sensitive data without sharing that data.

*What will I have when I finish?*
You build three things. The first is a workspace in which Claude already knows your research. The second is an agent that looks for new papers in your field and reports to you weekly. The third is a benchmark of five tasks, which shows whether a newly released model is better at your own work.